**Turns ending near 200K tokens with a custom base URL**

On versions older than v2.1.299, Claude Code pointed at a custom `ANTHROPIC_BASE_URL` stopped the turn close to an assumed 200K context window without sending the request, showing an error that began `Prompt is too long · automatic compaction failed`. Either of two steps addresses it: updating to v2.1.299 or later, or setting the model's context window. More generally, Claude Code should be told the real window whenever its assumption differs from it. The assumed figure can appear in the warning that Claude Code doesn't recognize your model ID.